Grace is onboarding at a company that reaches Claude through Amazon Bedrock. She wanted a guided way to learn Claude Code in VS Code. She also kept copying sentences out of her bookmarks and pasting them into the prompt box in order to ask about them.

Claude Code 2.1.359 (January 5, 2027) brought two relevant additions to VS Code. Text selected in the Bookmarks panel gained Quote and Side question, so Grace highlights a passage there and chooses one of the two actions instead of copying and pasting. The release also added the Learn Claude Code checklist on Bedrock, Vertex, Foundry and gateways. Her Bedrock setup is on that list, and a colleague whose team uses Vertex, Foundry or a gateway gets the checklist as well.